**Permissions needed to run binder design jobs on Kubernetes**

To submit binder design steps as Kubernetes jobs, an identity scoped to a single namespace must be able to create, get, list, watch and delete Jobs, Pods and PersistentVolumeClaims, read `pods/log` and use `pods/exec`. Cluster-wide rights and node access are not part of it. Some sites demand more of the namespace, such as quotas, priority classes or pod-security labels, so the cluster's admission policies have to be consulted. On a default cluster, Binder Gauntlet's Route B meets the need with an example Role that begins:

```yaml
kind: Role
apiVersion: rbac.authorization.k8s.io/v1
metadata: {name: binder-design, namespace: <your-namespace>}
```